**Getting knowledge out of your head and into Claude's context**

Some tasks rely on things that only you know, and it can be unclear which of them Claude requires. Guessing is unnecessary: have Claude ask you questions about your work, and tell it to record what you say. Claude then pulls out the information it needs. Claude Academy's AI Fluency for Scientists (beta) teaches this technique in the lesson titled "Let Claude interview you."